Preserved thinking across models concerns whether a conversation's reasoning survives a change of model. For Claude Fable 5.2 and Claude Mythos 5.2, it doesn't survive every switch. Some switches drop the reasoning and raise no error; going back to Claude Fable 5.1 is one example. Before moving a Messages API conversation to or from either 5.2 model, check whether that particular switch keeps the reasoning.